# Questions and answers: prompt injection and the computer use tool

**What is prompt injection in the context of computer use?**
The computer use tool shows Claude a desktop through screenshots, so Claude reads whatever is on screen. Prompt injection happens when that content holds instructions. Text on a webpage or embedded in an image can, in some circumstances, be followed by Claude even though it conflicts with what the developer asked. The recommended response is to isolate Claude from sensitive data and actions.

**Does Anthropic provide any defense?**
There are two layers. The model is trained to resist such injections. In addition, classifiers automatically scan whatever the computer use tool returns, screenshots for example, and flag possible injections.

**What happens when a classifier flags something?**
It steers the model to verify that the instruction truly came from you before the model acts on it.

**Do I need to enable the classifiers?**
No. Scanning is automatic whenever the computer use tool is in use.

**Can they be switched off?**
Yes. The protection doesn't suit every use case, and a deployment with no human in the loop is one example of a poor fit. To opt out, contact Anthropic support at https://support.claude.com/en/.

**With the classifiers running, is a sandbox still needed?**
It is. The other precautions stay important alongside the classifiers. Run the desktop in a dedicated virtual machine or container with minimal privileges, withhold data such as account logins, and limit internet access to an allowlist of domains. Risks are higher when Claude interacts with the internet, which makes the allowlist especially relevant for tasks that involve browsing.